New to a team that builds a parking-garage pricing tool, a developer searches the Python client for ways to follow an agent session and finds nothing at the top level. The session event stream of Claude Managed Agents is a beta feature, so the Python SDK keeps its methods under `client.beta.sessions.events`:

```python
history = client.beta.sessions.events.list(session.id)
```

The `stream` and `send` methods live in the same place. The feature's beta header is `managed-agents-2026-04-01`.

The team has also asked where the tool can be hosted. The session event stream is available, with beta status in each case, on four platforms: the Claude API, Amazon Bedrock, Claude Platform on AWS, and Claude Models on Google Cloud (Anthropic managed).